**Team standard: handling keys for the Claude Compliance API**

These rules cover Compliance Access Keys and Console Admin API keys (prefix `sk-ant-admin01-`).

**Rule 1. Retire keys deliberately.** Compliance Access Keys never expire on their own. A key that is no longer needed stays usable until its owner deletes it.

**Rule 2. Treat deletion as instant.** For either key type, the next request after deletion loses access. There is no grace period.

**Rule 3. Rotate with an overlap.** Create a key with the same scopes, update the integration to use it, verify that the integration succeeds, and delete the old key last. Keep stored pagination cursors, which stay valid because they are scoped to the organization, not the key.

**Rule 4. Record when a Console Admin API key was created.** Its scopes depend on that moment, so a replacement can differ from the original. One created while the Safety Cases API is available also gets the scopes for Safety Cases.

**Rule 5. Read the whole 403 during verification.** A call beyond the key's scopes returns `permission_error` with a message such as:

```
Missing required scopes. Got: ['read:compliance_activities'] Needed one of: ['read:compliance_user_data', 'read:org_audit']
```

The first list is what the key carries and the second is what the endpoint accepts. Code that parses the message must also handle `Needed: [...]`, the wording on the delete endpoints.

**Rule 6. A leak overrides Rule 3.** Delete the key immediately, audit the Activity Feed for what it did, and rotate any downstream credentials within its reach. Don't declare the key unused on the strength of that audit: some Compliance API calls, including successful ones, leave no `compliance_api_accessed` activity.